**Q: I assumed Claude Enterprise was a superset of everything. Does the third-party deployment of Claude Desktop do anything Enterprise can't?**

Yes, Claude Enterprise is not a strict superset. Claude Desktop on third-party (3P), the deployment mode that sends inference through a provider you configure, has three capabilities that Claude Enterprise lacks. First, it connects to your own cloud provider for inference. Second, it offers data residency in multiple regions. Third, it keeps conversation history stored on the device. All three are marked as unavailable in Claude Enterprise and available on 3P, so if any one of them is what your team is after, Claude Desktop on 3P is the option that provides it.